As an indicator of responsiveness, time to first token (TTFT) matters most where users expect quick initial feedback. TTFT is the time a language model such as Claude takes to generate its first output token after receiving a prompt. Chatbots, interactive applications, and real-time systems are the settings where it is particularly relevant, and a lower value gives their users a more seamless and engaging experience.